When `ncr-writeup` or `root-cause-capa` runs in Anthropic's Claude for Manufacturing plugin, whether directly or through `inspection-to-capa`, which runs them both, the page they publish stores `ncrs` records following `contracts/quality-register-record.md`. That page is the plugin's Quality dashboard. Its title is fixed as `<Site>: Quality Register`, so a site named Fairview gets `Fairview: Quality Register`.